How much the advisor tool may produce in a single call can be capped in the beta Messages API of Claude Platform. The cap covers thinking plus text, applies per call, and cannot be lower than 1024 tokens. It is set with the optional `max_tokens` field of the `advisor_20260301` tool definition. This example uses the lowest allowed value, with `MODEL_ID` as a placeholder for a model identifier.

```json
{
  "type": "advisor_20260301",
  "name": "advisor",
  "model": "MODEL_ID",
  "max_tokens": 1024
}
```